**One handshake point for MCP tasks**

A client using the redesigned MCP tasks does not flag individual requests with `task`, and it does not call `tools/list` as a warmup to learn which tools accept tasks. It declares the extension capability `io.modelcontextprotocol/tasks`, and the server may then answer an ordinary request with a task handle. This ability to return tasks unsolicited was set out in SEP-2663, the Model Context Protocol Tasks Extension proposal created on 2026-04-27. The proposal is a historical record, so the current specification takes precedence.